A developer tracking usage on a Claude API request that involved compaction, the advisor tool, or a server-side fallback won't see all of the activity in the top-level output figures. Neither `usage.output_tokens` nor `usage.output_tokens_details.thinking_tokens` covers a compaction summary, an advisor call, or an attempt made before the fallback. Each of those is recorded separately in `usage.iterations`. No thinking breakdown is available there, because an iteration entry has no thinking token count.